The Scriptivox plugin for Claude accepts a recording by three routes. A user can ask Claude to transcribe a Google Drive or Dropbox link. A user can also drop a file into the upload box that appears in the chat. The third route is to send a bot that records a call on Zoom, Google Meet, Teams or Webex.